`tunnel-gateway` (the proxy) and `tunnel-client` are the two images in a Claude Enterprise MCP tunnel release. Anthropic's release workflow signs both of them, along with the Helm chart. Helm, Argo CD and Docker don't check those signatures, so verify them yourself with cosign before each install or upgrade. If you built images for a forward proxy on a different release, build them again on the release that you verified.